**Halfway through a Claude Tag thread, need a second repo. Start over?**

No need. Ask Claude to add the repository in the same Slack thread, for example:

```
add acme/data-pipeline
```

Claude posts a **Confirm** button, and you confirm the addition with it. Seeing the button doesn't guarantee access: if the repository isn't allowed for this channel, Claude tells you after you confirm.

A new thread is the fix for a different problem, when Claude began working in the wrong repository because the request didn't name one. In that case, start a new thread and name the right repository in your first message.